Claude Tag spend limits come in two kinds. The organization-wide limit is a hard cap on total Claude Tag spend across every channel, and spend can't exceed it. Per-channel limits apply to individual Slack channels on top of that cap, and new channels inherit a default limit. Threshold alerts notify admins at 75% and 95% of any limit. Claude Tag is the beta Slack integration for Team and Enterprise plans.